The PHP LSP plugin, by its marketplace listing's account, helps Claude better understand how a PHP codebase is structured. The listing also says that the plugin lets Claude navigate between files, classes and methods "with precision." PHP LSP does this by integrating Intelephense, a PHP language server, into Claude Code.